**When the Office add-in can't reach its endpoint**

A wrong URL, a stopped service, a firewall or VPN rule, or a required domain that the network doesn't allow can each keep the Claude for M365 add-ins from reaching the organization's LLM gateway or cloud endpoint. On third-party platform connections (a gateway, Bedrock, Vertex AI, or Foundry), the user sees this as "Connection refused" or a network error. Resolving it means ruling out those causes one at a time, including a comparison of the network's allowed domains against the add-in's network allowlist.